**`ask` and `deny` rules for terminal and tab tools**

An `ask` permission rule makes Claude request approval before it uses a tool, and a `deny` rule turns the tool off. In the Claude Code VS Code extension (version 2.1.339 or later for terminal and tab lookup), these rules in `~/.claude/settings.json` have Claude ask before reading your terminal and block it from listing your tabs:

```json
{
  "permissions": {
    "ask": ["mcp__claude-vscode__getTerminalCommands"],
    "deny": ["mcp__claude-vscode__getOpenEditors"]
  }
}
```

Your active file and selection travel to Claude separately from these two tools, so keeping them out of messages is a separate step.